A new general counsel has rewritten the company's negotiating positions, and the commercial counsel who reports to her finds that contract reviews still follow the old ones. He wants to update the setup, but he wants to see what will change before anything is replaced.

With the commercial-legal plugin from Anthropic's claude-for-legal repository, he can simply ask. When a user explicitly requests another run of setup, with words such as "let's redo the interview" or "my playbook changed", the cold-start-interview skill tells Claude to run the interview again and show a diff, a comparison of old and new text, before overwriting the practice profile. That profile is the file every other skill in the plugin reads first. The command form is:

```
/commercial-legal:cold-start-interview --redo
```